**Q: Does `cma-clean-workspaces` touch only sessions I've archived? I want to know what to back up first on our Docker Compose install of self-hosted Claude Managed Agents.**

It reaches further. The command permanently deletes the volumes of archived sessions and also those of sessions past the idle limit, so back up from both groups.

Copy the files you need from finished sessions and from any past the idle limit. Archive the finished ones from your API client. If the stack has a custom project name, export it as `COMPOSE_PROJECT_NAME`. Then, in the directory that contains `docker-compose.yml`, run:

```bash
docker compose exec sandbox cma-clean-workspaces now
```

This procedure is for a disk that's low on space. A disk that's already full needs the full-disk recovery steps instead.